**Q: We've shipped a few document Q&A tools on Claude without source references. In which situations are citations really worth adding?**

Claude's citations feature, which shows users where in your provided documents Claude found its information, is essential in four situations:

- Users need to verify that the information is accurate.
- The documents you're working with are sensitive or important.
- Being transparent about sources builds trust in your application.
- Users might want to read the original source material.

If any of these describes one of your tools, enable citations by adding a `title` and `"citations": { "enabled": True }` to each document block. Without them, users see answers as coming from Claude's memory and have no way to verify them.